A blanket grant, in a Claude Enterprise custom role, is an `organization` permission whose action is `capability_access_all` (every product feature) or `capability_access_all_ga` (every feature not labeled beta or research preview). `GET /v1/organizations/rbac_roles/{rbac_role_id}/permissions` in the Admin API lists it as one row and does not expand it into individual features. When totaling a role's access, count that row as everything its variant describes, since the features named in other rows are only part of the picture. Leave out model access, `permission_`-prefixed admin-panel permissions and `inference_hooks_inspection`, which it does not cover.